Driss is the freelance technician who looks after the software of several estate agencies. One office manager wants to link the agency's property system to Claude, and Driss likes to write down what each new tool talks to. His question is simple: which address does this add-on connect to?

The property system is Omnicasa, a real estate CRM, and the add-on is the Omnicasa plugin in the Claude marketplace. Among the things the plugin includes is a connector, itself named Omnicasa, which connects to `mcp.omnicasa.com`. That hostname is the entry Driss needs for his notes.

He can add that the plugin is for working with Omnicasa agenda, properties, contacts, tasks and messages in Claude, and that each user signs in with their Omnicasa account.